# The life of a screen share subscription, status by status (Zoom Video SDK, Windows)

The Zoom plugin for Claude includes a Windows Video SDK guide whose Canvas API example reacts to four share statuses. It does its bookkeeping per share rather than per user. One user may have multiple share actions active at the same time, such as a screen plus a whiteboard, and each `IZoomVideoSDKShareAction` in the callback represents a single share stream. The example records them in `activeShares_`, a `std::map<IZoomVideoSDKShareAction*, bool>`.

**Start: `ZoomVideoSDKShareStatus_Start`.** The app attempts to subscribe. It first checks the map and skips any share action found there. An entry is written only once the subscription has succeeded.

**Pause: `ZoomVideoSDKShareStatus_Pause`.** Nothing is torn down, because the subscription remains active. The app may choose to draw a "Paused" overlay.

**Resume: `ZoomVideoSDKShareStatus_Resume`.** This status takes the same subscribe path as Start. A share action that is still in the map is skipped by the duplicate check, and one that is absent gets a subscription attempt.

**Stop: `ZoomVideoSDKShareStatus_Stop`.** The app unsubscribes:

```cpp
auto it = activeShares_.find(pShareAction);
if (it == activeShares_.end()) {
    return;  // Not subscribed
}

IZoomVideoSDKCanvas* shareCanvas = pShareAction->getShareCanvas();
if (shareCanvas) {
    shareCanvas->unSubscribeWithView(shareWindow_);
}

activeShares_.erase(it);
```

A share action that was never recorded causes an early return. Otherwise `unSubscribeWithView` is called with the window handle `shareWindow_`, provided the canvas is not null. The entry is then erased from the map whether or not a canvas was available.